Kenji manages the online store of a sneaker retailer and advertises its range on Snapchat. He suspects the product data feeding his ads has problems, he has an idea for an ad built around a seasonal range, and he wants to understand how individual shoes are performing.

All three questions fall under `snapchat-ads-commerce-catalog`, a skill in the Snapchat Ads – Automations.app plugin listed in the Claude marketplace. It reviews Snapchat Ads commerce feed health, Collection Ads concepts and product-level results. Feed health covers Kenji's doubt about his product data. If he frames the seasonal idea as a Collection Ads concept, the skill can review it. Product-level results address his shoe-by-shoe question. Kenji adds the plugin to Claude from its marketplace listing, then uses `snapchat-ads-commerce-catalog` for a review of the feed, the concept and the results.